**Q: I'm in a metabolism lab and GLP-1 delivery is what I care about. My understanding of the Bio-Research plugin's case study is that I'd still keep the engineered T cell as the vehicle. Correct?**

No. In the GLP-1 (glucagon-like peptide-1) case study of the Parameter Fixation Strategy, part of the scientific-problem-selection skill in Anthropic's Bio-Research plugin, fixing GLP-1 delivery means letting the solution float. The skill calls the T cell suboptimal here because it is not designed for protein secretion. It names better options: peptide engineering for extended half-life, oral peptides, small molecules, or B cells, which offer better protein secretion. This framing is described as best for a trainee in a metabolism lab who cares about GLP-1, which matches your situation.